Claude Viewer, Claude User and Claude Admin are the display names of the three predefined Google Cloud IAM roles for Claude Models on Google Cloud (Anthropic managed), the Claude API run by Anthropic and reached through a Google Cloud project. Their role IDs are `roles/claude.viewer`, `roles/claude.user` and `roles/claude.admin`. All three are granted on the project. They stack in that order: Claude User allows everything Claude Viewer allows and more, and Claude Admin allows everything Claude User allows and more.